A platform engineer at a logistics firm maintains one shell script that fetches Anthropic's cases about flagged messages. His teams reach Claude in three ways, and he has set up a separate version variable for each route in case they differ. For List Review Cases (`GET /v1/compliance/review/cases`, in the beta Claude API reference), one variable is enough to match the documented examples. The example for the Claude API, the one for Claude Platform on AWS and the one for Google Cloud (Anthropic managed) all send the same header:

```bash
-H 'anthropic-version: 2026-10-21'
```

The URL and the authentication are what change. The Claude API call uses a bearer API key, the AWS call uses SigV4 signing, and the Google Cloud call uses a Google access token. The `anthropic-version` header is listed as an optional string.